# Two Zoom Rivet Clients in One App

The Zoom plugin, a Claude plugin for planning, building and debugging Zoom integrations, sits in the partner-built folder of Anthropic's knowledge-work-plugins repository. Its rivet-sdk skill includes an example titled "Multi-Client Pattern (Two Modules, Two Ports)". The pattern is for a single Zoom Rivet app that handles chatbot commands and also makes Team Chat API lookups.

The "two modules" of the title are two import paths. Each client class comes from its own module of the `@zoom/rivet` package:

```javascript
import { ChatbotClient } from "@zoom/rivet/chatbot";
import { TeamChatClient } from "@zoom/rivet/teamchat";
```

From these classes the example builds two objects, `chatbotClient` and `teamchatClient`. Slash commands are registered on the first of them. The method `chatbotClient.webEventConsumer.onSlashCommand` takes the command's name and an async handler. That handler receives `say`, a function that sends a reply, and `payload`, which carries data such as `userId`. The simplest command in the example is `help`, and it needs only `say`:

```javascript
chatbotClient.webEventConsumer.onSlashCommand("help", async ({ say }) => {
  await say("Rivet bot ready.");
});
```

Startup comes last. The construction of both clients, the handler registrations and the start calls all happen inside one async function. Once the slash-command handlers are registered, the example starts the Team Chat client, waits for it, and then starts the chatbot client:

```javascript
await teamchatClient.start();
await chatbotClient.start();
```

The sequence in the file is therefore: import both classes, construct both clients, register the chatbot's commands, start `teamchatClient`, start `chatbotClient`.